**One-off instruction or recurring guidance?**

An instruction that matters for a single task in a single conversation belongs in a prompt. Guidance that an agent will need in many conversations, such as a workflow or a set of best practices, would have to be provided over and over if it were delivered that way. Claude Managed Agents (beta) removes the repetition with a reusable, filesystem-based resource that loads on demand. That resource is a skill.